**Newline versus dispatch-and-attach in Claude Code's agent view**

To dispatch and attach in one step from Claude Code's agent view, the key combination since release 2.1.248 is ctrl+enter. To add another line of text without sending it, the combination is shift+enter, which was changed so that it behaves the same way as in the prompt. The field these two shortcuts apply to is the agent view dispatch input.